**`compartment_id`**

`compartment_id` is a string on the Claude API's Workspace object that identifies the Workspace's encryption compartment. How it is used depends on the cloud holding the customer-managed encryption key (CMEK). For an AWS KMS key that isn't bound to a user profile, reference the value in the KMS key-policy condition, which scopes the key to this compartment. On GCP and Azure, Anthropic enforces the compartment binding automatically, and the key configuration does not need to mention the value.